Ahead of a sample size calculation, the clinical-trial-protocol skill in Anthropic's anthropics/healthcare repository has Claude settle what the primary endpoint is, whether the trial is a randomized controlled trial (RCT) or single-arm, and whether it tests superiority or non-inferiority. The endpoint is read from the protocol's Section 3, Objectives and Endpoints, and both design choices come from Section 4, Study Design. This preparation is part of Step 4, "Clinical Protocol Operations and Statistics".